Before letting his crew use an AI tool on breakdowns, a plant engineer wants to know whether tickets will start changing on their own. He pictures a work order edited overnight with a cause that nobody on the floor checked.

The breakdown-diagnosis skill in Anthropic's Claude for Manufacturing plugin rules that out in its approval gates: "Everything this skill produces is a draft the technician or planner applies." Claude is told to write nothing back to any system of record, meaning the plant's official systems, such as the one holding maintenance tickets. The skill also states the specific rule outright: "Never update a maintenance ticket automatically."

When a machine goes down, Claude ranks the likely causes and drafts the related documents. The diagnosis is output that the technician applies, so any change to the ticket is made by a person.